**When is pre-warming Claude's prompt cache a waste because of the prompt itself?**

Three prompt shapes make a `max_tokens: 0` pre-warm request on the Claude API a poor deal.

A small prefix, or one below the cacheable minimum, has a negligible cold-write penalty, which leaves almost no latency to remove.

A prefix that varies per request or per user offers nothing shared to warm.

Many distinct prefixes warmed speculatively add up quickly. Each one is a write at roughly 1.25×, and the total cost can exceed the value of the latency you save.

Pre-warming suits a shared prefix that is large enough for a cold write to be noticeably slow, in a product where users see first-request latency and where there's a moment before traffic to send the call.